Web setup stopped being a prerequisite for remote-session features in Claude Code 2.1.101, since a default cloud environment is now created automatically; `/ultraplan` is one of the features covered. Some users belong to an org, or have an auth setup, that cannot reach Claude Code on the web. For them, plan mode in this version no longer displays the option labeled "Refine with Ultraplan".